Moving out of the Evaluation usage tier is what unlocks quicker output from Claude Mythos 5.2, Claude Opus 5.5 and Claude Fable 5.2 for an organization on Claude Platform. After it reaches Start, Build or Scale, there is no access request to file for those three models. What makes this possible is the default fast mode rate limit, which those models carry in each of the three tiers.